Ravi has been deciding case by case, usually in a hurry, whether to paste a given file or result into an AI chat. Some days he shares freely and later second-guesses it; other days he holds back everything and gets little help.

The opening section of AI Fluency for Scientists, a beta course on Claude Academy, is called "Lay the groundwork," and it asks learners to settle these questions in advance. Before giving an AI their work, they develop a plan for how they will collaborate with it and what data they feel comfortable sharing. Ravi would finish the section understanding different approaches to collaborating with AI, and holding his own rules for what he wants to share.